For two hours, the developer of a public aquarium's feeding-log summarizer has been reverting commits. A few Claude API calls returned HTTP 500 that morning, and he wants to find the change of his that broke them.

He can stop searching his commit history. On the Claude API, a 500 comes with the error type `api_error`, and its common cause is a service issue on Anthropic's side. The error is retryable, so the summarizer should resubmit the affected logs instead of marking them as permanently failed.

The status code tells him where to look. A fault in the request's format or parameters is reported as 400 `invalid_request_error`, which is not retryable and does call for a change in his code. He routes 500 responses to the retry path and 400 responses to his bug list.